A ski-wax brand's publishing service maps each known plugin error to a handler and throws a fatal exception in the default branch. A reviewer asks what happens on the day an unlisted value shows up.

The question matters, because the Plugins API for Claude Enterprise does not have a closed set of `error_code` values. New codes might be added. A client should treat a code that it does not recognize the way it treats the response's HTTP status.

The default branch should therefore fall through to status handling. An unfamiliar code on a `400` is handled like other invalid input. On a `503`, it is retried with backoff, up to the client's own limit, provided the request is safe to repeat; an upload might have been stored already. Logging the code with the response's `request_id` helps when contacting support.